**The privacy policy conflict check in the use-case-triage skill**

The privacy-legal plugin in Anthropic's claude-for-legal GitHub repository includes a skill, run as `/privacy-legal:use-case-triage`, that decides whether a data processing activity needs a privacy impact assessment (PIA) or can go ahead. Step 4 of its workflow compares the activity with what the company has already promised. Claude is instructed to open `~/.claude/plugins/config/claude-for-legal/privacy-legal/CLAUDE.md`, read the part headed `## Privacy policy commitments`, and test the proposed activity against every commitment stated there.

Five common conflicts are named for Claude to catch:

1. **Unlisted data.** The policy says "we collect X, Y, Z" and the activity collects W. Either the policy is updated before launch or collection of W stops.
2. **Disclosure to a vendor.** The policy says "we don't sell or share data with third parties," yet data passes to a vendor for the vendor's own purposes. Claude is to research whether that flow is a regulated "sale," "share," or other disclosure category under each applicable regime.
3. **Retention.** The activity keeps data longer than the limits the policy states.
4. **New purpose.** The policy restricts data to one purpose, and the activity uses it for another without fresh consent or a legitimate interest assessment.
5. **User rights.** The policy specifies the rights that users are offered, and the activity creates a new data category that the rights process wasn't built for.

A direct conflict produces the classification STOP. The skill rules out "proceed with caution" as an answer, because the conflict has to be resolved, through a policy update or a redesign of the activity, before the activity proceeds.